A WARNING badge on a variant in a hillclimb eval report signals that a caveat has been attached to that variant, and the caveat's text appears on hover. Readers should not assume the flagged results were dropped, because the variant still takes part in the report's tables and charts. The badge and its hover text come from the variant's `suspicious.note` field in the hillclimb state schema (v2).